`vscode://anthropic.claude-code/open` links for the Claude Code VS Code extension can carry a prompt, and version 2.1.333 (November 30, 2026) put a length limit on it. From that release, a link whose prompt is over 5,000 characters is refused. Anyone building such links should keep the prompt at or under that length.